A book club's discussion bot is adopting `AsyncAnthropic` from the Anthropic Python SDK. Its developer would like to keep the plain `def` function that prints each request to Claude and the status of each reply.

That function is middleware, code that wraps each request and response, and `AsyncAnthropic` accepts only the async kind. Converting it takes four edits: `def` becomes `async def`, the forwarding call gains `await`, `CallNext` becomes `AsyncCallNext`, and `APIResponse` becomes `AsyncAPIResponse`.

```python
async def logging_middleware(
    request: APIRequest, call_next: AsyncCallNext
) -> AsyncAPIResponse[Any]:
    print(f"-> {request.method} {request.url}")
    response = await call_next(request)
    print(f"<- {response.status_code}")
    return response
```

The structure is unchanged. Lines above `await call_next(request)` run on the way out, lines below it run on the way back, and the function returns the response.